A solutions architect is planning an app with three kinds of work: careful planning, writing code, and small quick jobs. She would like to see how another company divided such work among AI models.

Anthropic's case study of Rocket (Rocket.new), a single-prompt website generator, describes a hybrid approach that routed tasks across three Claude models:

- Claude Opus 4.6 handled deep research and strategic decisions about site architecture and user flows.
- Claude Sonnet 4.5 powered code generation, producing clean, production-ready HTML, CSS and JavaScript.
- Claude Haiku 4.5 was used for speed- and cost-optimized tasks where lighter processing was sufficient.

According to the case study, this split let Rocket optimize for both quality and cost. The choice of model was one of the decisions Rocket's system made for each prompt before generating any code.